**Does the `Svg` under my shader matter?**

*My shader paints over everything, so I figured I'd toss in a placeholder SVG as the `Shader` child. Nobody sees it anyway, right?*

Some people will see it. In a Claude Code mod, the Desktop app draws the shader's output over the `Svg` child of the `Shader` element, but when the shader can't run, the `Svg` is all that shows. Reduced motion being on is one such case, since it keeps any shader from running. Draw the `Svg` as a finished picture that looks right alone. It can be simple, such as a solid fill:

```javascript
const STILL =
  '<svg xmlns="http://www.w3.org/2000/svg"' +
  ' viewBox="0 0 1 1" preserveAspectRatio="none">' +
  '<rect width="1" height="1" fill="#1a3a9c"/>' +
  '</svg>'
```

`Shader` requires Claude Code v2.1.326 or later in the Code tab.